Users of a live pair-programming tool watch long code suggestions appear slowly on screen. The company doesn't want to give up answer quality by lowering effort, and it is willing to spend more per request.

Fast mode on Claude Platform fits this case, because it buys speed with money. Setting `speed: "fast"` on a request to Claude Fable 5.2 or Claude Opus 5.5 gives up to 2.5x higher output tokens per second. The tokens are billed at twice the standard token prices.

One detail affects the design. Switching speed in the middle of a conversation misses the prompt cache, which is the feature that lets repeated context be billed at the cache-read price. A toggle that flips speed between turns would cause such misses, so the tool does better to choose a speed when a coding conversation starts and keep it for later turns.